**I'm writing a test for my Claude Code mod, and when I call `press` it fails with `key each once`. The odd part is that I never set keys on my buttons, so how can there be duplicates?**

Leaving `key` off is the likely cause. When several buttons have the same label and no `key` prop, they all share that label as their key. Two buttons labeled "Retry", for instance, both end up keyed as "Retry". The `key each once` message from `press` says the drawing holds more than one button with the key you passed to it. Set a distinct `key` on each button in the tree your `ui.render` hook returns, then pass the key of the button you want to `press`.